The model string can be the cheapest cost lever for a Claude API workload running a model a generation or two behind the current one in its tier. Check this before moving down a tier. In Anthropic's published runs, the cheapest upgrade was often the new model at a lower effort setting. Savings are not guaranteed and need measuring on the workload: Claude Fable 5.2 at default effort cost more per solved task than Claude Fable 5.1 on a coding benchmark, and on one research benchmark it cost less per task but scored lower.